"My server never restricted its tools, so is there anything to migrate in the body?" There is, for anyone moving Claude's beta MCP connector off the deprecated `mcp-client-2025-04-04` format. An old Messages API request could expose everything on a remote Model Context Protocol (MCP) server simply by having no `tool_configuration`. The new request pairs that server with an entry in `tools`:

```json
{
  "type": "mcp_toolset",
  "mcp_server_name": "example-mcp"
}
```

No `default_config` appears and no `configs` either. This bare object is the MCPToolset that stands for all tools enabled.